**Q: Honestly, I'm skeptical. Is there a concrete case where adding BM25 to vector search changed what came back?**

Claude Academy's course on Claude with Google Cloud's Vertex AI tests this with the query "what happened with INC-2023-Q4-011?", and the hybrid approach gave much better results than vector search alone.

Vector search by itself returned Section 10 (Cybersecurity Analysis) followed by Section 3 (Financial Analysis). The hybrid RAG pipeline, which merges semantic vector search with BM25 keyword search, produced this order:

1. Section 10, Cybersecurity Analysis, the actual incident report
2. Section 2, Software Engineering, which supplies relevant context
3. Section 5, Legal Developments, less relevant but still related

Both approaches put the incident report first. The visible difference is second place, where the relevant Software Engineering section replaced Financial Analysis.